# Worked example: writing field_values.json for the anthropics/skills pdf skill

The pdf skill in Anthropic's anthropics/skills repository fills a fillable PDF form from `field_values.json`, a list of the values to enter. The skill's own example covers a last-name field and a checkbox:

```json
[
  {
    "field_id": "last_name",
    "description": "The user's last name",
    "page": 1,
    "value": "Simpson"
  },
  {
    "field_id": "Checkbox12",
    "description": "Checkbox to be checked if the user is 18 or over",
    "page": 1,
    "value": "/On"
  }
]
```

Both entries use the same four keys: `field_id`, `description`, `page` and `value`. The IDs `last_name` and `Checkbox12` have to be the ones that `extract_form_field_info.py` reported, and each `page` has to match the page value in field_info.json, the file that script writes.

The first entry simply holds the text "Simpson". The second holds "/On" because a checkbox is checked by giving it the `checked_value` listed for it in field_info.json, where every checkbox also has an `unchecked_value`. Had the form included a radio group, Claude would have looked at its `radio_options` list, in which each option has a `value` and a `rect` for its button, and copied one `value`. A multiple choice field would have shown `choice_options`, each with a `value` and display `text`.

With the file ready, Claude runs:

```
python scripts/fill_fillable_fields.py <input pdf> <field_values.json> <output pdf>
```

The script creates the filled-in PDF and verifies the field IDs and values. Any error messages it prints mean, under the skill's instructions, that Claude should fix the affected fields and try again.